**How to Phrase Requests for the Informatica Plugin for Claude**

The Claude marketplace listing for the Informatica plugin names four uses and pairs each with an example prompt. The plugin works with the catalog of Informatica Intelligent Data Management Cloud (IDMC), and these prompts show how to ask it for help.

1. **To find governed data,** describe the subject and the governance property that matters. The listing's example is: "Find certified tables with customer revenue data and tell me who owns them".

2. **To check sensitivity before querying,** name the column and its schema, then ask about classification and policy together: "Is the customer_email column in the billing schema classified as sensitive, and what policies apply to it?"

3. **To look up glossary terms,** quote the business term and ask where it is put into practice: "What does 'active subscriber' mean in our business glossary, and which datasets implement it?"

4. **To get safe-usage guidance,** state the goal and ask for both datasets and limits: "I want to build a churn report. Which certified datasets should I use and what usage restrictions apply?"

Each of the four examples pairs two requests in one message. The first asks for tables and their owners, the second for a sensitivity classification and the policies that apply, the third for a definition and the datasets that implement it, and the fourth for certified datasets and usage restrictions.